**Q:** Total beginner here. My app is slow and I'd like Claude's help with it. How do I actually begin?

**A:** Anthropic's article "Optimize code performance quickly" (October 6, 2025) gives two starting points. For immediate performance analysis, visit Claude.ai, the web interface, and paste in your slow functions. The article says you get complexity analysis, meaning how the function's work grows with its input, along with optimization recommendations. No setup is required.

For comprehensive optimization, install Claude Code, the agentic coding tool that works in your terminal:

```
npm install -g @anthropic-ai/claude-code
```

Then launch it inside your project by running `claude`.